**I've got the opening framing written for each segment. What else does QuickDesign put in the Seedance prompt after that?**

In the structure that the QuickDesign skill (anthropics/claude-plugins-community) gives for a multi-segment Seedance R2V (reference-to-video) prompt, five parts follow the first-frame framing. They are the identity anchor (`@Image1`), the scene or setting, an action line describing what the subject does, the quoted speech, and lighting/format. If location continuity matters, the setting carries the pin "in the same exact setting". Camera-motion verbs stay out of the prompt in both cases, whether the segments share the default framing or follow a cinematic progression that the user explicitly requested.